Two checks settle which hosting option fits a Claude workload in Microsoft Foundry. First, is the required model hosted only on Anthropic? Second, does the workload use a feature that is available only under Anthropic hosting? A yes to either points to Hosted on Anthropic, which has all Claude models available on Microsoft Foundry. Otherwise the recommendation for most workloads applies, and that is Hosted on Azure, whose catalog holds some, not all, Opus, Sonnet, and Haiku models.